# Reference card: constructor argument, environment variable or per-request option

Some settings of the Anthropic Python SDK can live in code or in the environment. This card lists where each connection-related setting goes.

| Setting | In code | Environment variable |
| --- | --- | --- |
| Server address | `base_url` on `Anthropic` | `ANTHROPIC_BASE_URL` |
| Workspace ID for `AnthropicAWS` (beta) | `workspace_id` | `ANTHROPIC_AWS_WORKSPACE_ID` |
| Workspace ID for `AnthropicGoogleCloud` (beta) | `workspace_id` | `ANTHROPIC_GOOGLE_CLOUD_WORKSPACE_ID` |

`AnthropicAWS` is the client for Claude Platform on AWS. `AnthropicGoogleCloud` is the client for Claude Models on Google Cloud (Anthropic managed). Both are in beta, and they share the argument name `workspace_id` while reading differently named variables.

**Server address.** `base_url` changes which server receives the requests, which suits a test server.

**Proxy.** A proxy is configured on the HTTP client object, and that object goes into `http_client`. The two settings combine freely:

```python
from anthropic import Anthropic, DefaultHttpxClient

client = Anthropic(
    base_url="http://my.test.server.example.com:8083",
    http_client=DefaultHttpxClient(
        proxy="http://my.test.proxy.example.com",
    ),
)
```

Deleting the `base_url` line and exporting `ANTHROPIC_BASE_URL` with the same address is the alternative for the server setting.

**Conflict rule.** Should `DefaultHttpxClient` be given a `transport` alongside `proxy`, the proxy wins. Requests flow through it, and the transport is skipped.

**Scope.** The example above fixes the HTTP client at construction. When only certain requests need a different one, customize it per request instead:

```python
client.with_options(http_client=DefaultHttpxClient(...))
```

In either place the value has to be an `httpx2` client, because one from the separate `httpx` package raises a `TypeError`.